**Q: I opened a SEP pull request for MCP a while ago and no maintainer has picked it up. I heard these get auto-rejected after some deadline. True?**

Not quite. Under SEP-1850, accepted on 2025-11-28, a Model Context Protocol (MCP) proposal, or SEP, needs a sponsor, meaning a Core Maintainer or Maintainer who champions it through review. If the SEP does not find a sponsor within six months, Core Maintainers may close the pull request and mark the SEP as `dormant`.

The wording is "may", so closing is a decision by the Core Maintainers. `Dormant` is also its own terminal state, listed separately from `Rejected`. To seek a sponsor, tag potential sponsors from `MAINTAINERS.md` in the specification repository.